Silence is the starting state of Anthropic's public beta Rust crate `anthropic`: its logs go through `tracing`, and output begins only after the program installs a subscriber or a `log` logger. From then on, retries of Claude API calls show up at the `info` level, and `debug` adds every request and response with headers. Apart from a few safe ones, the values of request headers are redacted. These entries are emitted under the target `anthropic::http`.